**Q: I came across a skill called tres-data-collection-commit. What is it for, and what do I need to use it?**

It belongs to the TRES Finance plugin for Claude Code, which lives in the anthropics/claude-plugins-community GitHub repository. The skill triggers on-chain data collection in Tres Finance, an operation the platform calls a "Commit". It works on wallets that have already been onboarded, so registering new wallets is a separate job done beforehand. Its compatibility line reads "Requires TRES Finance MCP connected (https://ai.tres.finance/mcp)". That connection has to be in place first, because the skill checks authentication and triggers the commit through the TRES MCP tools.